Side effects from evaluating a Claude app can be either contained or prevented. Containing them means sending cases to the production endpoint under test or mock user IDs, so the real code runs and its activity lands on an isolated test account that is simple to clean up. Preventing them means replacing database writes, outbound emails and other external effects with mocks while leaving all remaining code real. The claude-api skill's eval workflow names the second approach a thin test-mode wrapper.